Teams on Claude Enterprise keep their chats, projects, connectors, skills, and plugins when chat and Cowork are combined into a single Claude. According to Anthropic's October 2026 announcement, all of these carry over to the new setup, the unified Claude experience, where one conversation can handle either a quick question or a full project.